# Troubleshooting: three refusals in Claude Tag Terraform applies

These entries cover Anthropic's Terraform provider for the Claude Tag API, a beta available only to Claude Enterprise organizations.

## `runner_pool_restricted`

**Symptom:** Applies used to work and now each one fails. Unrelated edits to the same resource, such as new `instructions`, aren't saved either.

**Cause:** The channel or workspace stores a restricted runner pool, possibly because an organization owner moved it onto one, and the apply would change or clear the pool's ID. The failure discards all of that resource's changes. A first apply, or an apply of `settings = {}`, can hit the same error.

**Fix:** Read `settings.environment_id` from the channel or workspace data source, and declare that `ccpool_` ID on the resource. The value below is a placeholder:

```hcl
settings = {
  environment_id = "ccpool_..."
  # other declared settings unchanged
}
```

## `slack_channel_enabled`

**Symptom:** Removing a channel is refused with this code.

**Cause:** Claude is on in the channel. The value may be inherited, so confirm it through the `anthropic_beta_claude_tag_slack_channel` data source: set `include_inherited = true` and read `settings.enabled`.

**Fix:** Apply `enabled = false`, then retry the removal.

## `400` with no error code on removal

**Symptom:** Removing a channel returns a `400`, and the error carries no code.

**Cause:** One of the channel's settings stops the API from removing it. Disabling Claude won't get past this refusal.

**Fix:** Have Terraform stop managing the channel, and ask an organization owner to perform the removal in claude.ai.